Picture a research request that draws on many sources, or a review that covers several hundred documents. In Claude Managed Agents, an agent facing that much material can put many agents to work on it, phase by phase, with the whole effort running in the background. Each such effort is called a workflow run, and the capability that makes it possible is named dynamic workflows.